After an acquisition, a ticket-resale marketplace is porting its Python seat-finder assistant to C# and Go. The engineers keep looking for a place to drop the list of callable functions among the request parameters, as the original did.

The assistant uses the SDK tool runner, a beta Claude Platform helper that executes Claude's tool calls, and the spot where tools are handed over differs by language:

- Python, TypeScript, PHP and Ruby accept a `tools` parameter, as in Python's `tools=[get_weather, calculate_sum]`.
- Java adds them one at a time with `.addTool(...)` on the `MessageCreateParams` builder.
- C#'s `client.Beta.Messages.ToolRunner` takes `MessageCreateParams` first and the list second, such as `[getWeatherTool, calculateSumTool]`.
- Go's `client.Beta.Messages.NewToolRunner` puts tools first, `[]anthropic.BetaTool{getWeather, calculateSum}`, followed by `anthropic.BetaToolRunnerParams`.

The C# and Go ports both use a separate argument, in opposite positions.